The `tres-erp-rule-suggestions` skill in the TRES Finance plugin gives Claude a lesson about mismatches between an organization's chart of accounts (CoA) and its cost basis mode. When the structure of the CoA doesn't align with that mode, Claude should always present the option of changing the cost basis strategy so that it matches the existing CoA. The skill says this is often the cleanest path, and it wants the lesson applied proactively rather than after the user hits the problem.